**Getting the sandbox controller onto GKE without later surprises**

Two problems can show up late in a self-hosted Claude Managed Agents install on Google Kubernetes Engine. One is a sandbox chart that installed cleanly and then rejects `helm upgrade`, which can happen with Helm 4.0.0 through 4.1.0 on GKE 1.36.3-gke.1767000 or later, so choose a Helm version outside that range. The other is a skipped migration check on a cluster where the sandbox controller was enabled earlier, a check that applies even if no sandbox exists. For a cluster without the controller, this command enables it as the Agent Sandbox add-on:

```bash
gcloud beta container clusters update <cluster> --enable-agent-sandbox
```